"What if the scanner stops to ask something at three in the morning and nobody is there?" That was the worry of Lena, an engineering manager whose team schedules its automated checks overnight.

The Claude Security plugin for Claude Code addresses this in its ci-review skill, the scan that the plugin's GitHub Action runs unattended. The skill tells Claude: "Ask no questions at any point." Two rules replace the missing person. First, the scan has a fixed start confirmation, and invoking the skill counts as the user's "Yes" to it, so that step is already answered. Second, the skill follows recipes, the plugin's written scan and patch procedures, and where a recipe would ask a question, Claude is told to take the recipe's "I don't know" default and say what it chose. Lena's team can therefore learn which defaults were taken.